**Would Claude Opus 4.8 be cheaper than Claude Opus 5 for high-volume moderation?**

*My thinking was that the lower version number would cost less, so we could save money by moderating with it.*

It wouldn't save anything. In Anthropic's estimate for moderating 1 billion posts per month, both models come to $180,500 USD monthly. Each is priced at $5.00 per MTok (million tokens) of input and $25.00 per MTok of output, so 28,600 MTok of input costs $143,000 and 1,500 MTok of output costs $37,500.

The large saving comes from moving to a smaller model. The same workload on Claude Haiku 5.5 is estimated at $3,610 USD per month, one fiftieth of the figure for either Opus model. These are estimates, and real costs might differ.